Years of handovers left Henrik with a managed configuration that includes an undocumented option for a gateway that checks device certificates. He administers a shipping company's third-party (3P) deployment of Claude Desktop and wonders whether the option still does anything.

If it is the undocumented client-certificate fallback setting, releases from 1.49585.0 on no longer read it, because the app presents TLS client certificates natively. Claude Desktop v1.52386.0 (2026-09-10) deprecated the setting. Deployments that still set it kept working unchanged, but the release scheduled two dates: an in-app deprecation warning for users from November 3, 2026, and the end of the setting's acceptance on November 17, 2026. Henrik should first confirm that every device is on 1.49585.0 or later, and remove the setting once they all are.